Sending `billing_policy` in a Claude API request brings a second requirement with it, because the request then depends on a feature still in beta. That feature is Linked billing, which charges a product's Claude usage to each customer's own Claude organization, and such a request must carry the beta header `user-profiles-billing-2026-10-01`. Other calls from the same product, those that leave `billing_policy` out, can go without the header.